"Agent not triggering" is a debugging entry in the plugin-dev agent triggering guide for Claude Code plugins. It lists three checks: whether the prose in the frontmatter `description:` field names the right trigger scenarios, whether the scenarios in the agent body cover the phrasings the user actually uses, and whether a more-specific competing agent is winning the routing decision. The fix it gives is to add or expand scenarios in the body and tighten the prose summary in `description:`.